Users of a tutoring app stare at a blank box until the agent's whole answer lands at once. The front-end developer wants words to appear while they are being written.

Claude Managed Agents offers live text previews as an opt-in. He adds this parameter to the session's event stream URL:

```
event_deltas[]=agent.message
```

The stream then delivers `event_start` and `event_delta` events while the model is still writing, and he can render them as they arrive.

These previews have limits. They are stream-only, best-effort and never persisted, so they will not appear in the event history and should not be saved as the answer. The buffered `agent.message` that follows is the record. His interface should show the deltas as a draft and replace them with that `agent.message` when it arrives.